An integration engineer runs coding sessions in the cloud and connects them to an in-house tool server. After an update he wants to know which version of the protocol his connectors will ask for, and how to step back if the older behavior suits his server better.

Claude Code 2.1.299 changed the MCP connectors of cloud sessions and Remote Control to negotiate MCP protocol version 2026-07-28 by default. The new default is stated for installs that fetch no flags, so the engineer should keep that condition in mind when judging whether it applies to his setup.

Opting out takes one setting:

```
MCP_PROTOCOL_NEGOTIATION=legacy
```

With that value in place, his install opts out of the new default negotiation. Left unset on an install that fetches no flags, cloud session and Remote Control connectors negotiate 2026-07-28.